**I call the first-party Claude API over raw HTTP from a Go service. What has to be edited for Claude Platform on AWS?**

Leave the request bodies and response handling alone: Claude Platform on AWS serves the Claude API at `/v1/{endpoint}` with the same shapes. Three things change:

* The base URL becomes `aws-external-anthropic.{region}.api.aws`.
* Authentication uses AWS IAM (SigV4) or an API key generated in the AWS Console.
* Inference and resource requests carry the `anthropic-workspace-id` header.

If you'd prefer an SDK to raw HTTP, the Anthropic SDK has a separate client for this platform, in beta, which in Go is `anthropicaws.NewClient()`. Before porting, confirm that the features your service depends on are available, because some platform features differ from the first-party Claude API or aren't supported.